**Q: I assumed the local session list in the Claude Compliance API put the most recently active sessions first, but a session someone used five minutes ago is far down my results. Is that a bug?**

No, the list is sorted by when sessions started. `GET /v1/compliance/apps/sessions/local` orders its `data` array by `created_at` descending, where `created_at` is the time of the session's first retained inference call. Sessions with the same `created_at` are placed in a fixed server-side order.

The `updated_at` field, which holds the time of the last retained inference call, never participates in the ordering. An older session with fresh activity therefore keeps its position. The `updated_at.gte` query parameter can filter for recent activity, but it leaves the order unchanged.